**My shared Claude Code session flipped to Private and I never touched it. Sharing it again gives "Couldn't share this session. Try again." I've tried again. What happened?**

Those two symptoms match a link that Anthropic has turned off, which can happen after an abuse or copyright review, for example. In that situation the Claude Code session shows as **Private**, and any attempt to share it again fails with "Couldn't share this session. Try again."

Although the message says to try again, a link that Anthropic turned off can't be restored. It belongs with the other unrecoverable cases, such as a deleted session or a session that became one you can't share.